**Grepping a Claude Sonnet 5.5 codebase before the jump to Claude Opus 5.6. Which strings should I hunt for?**

Search for `between_tools` first. That thinking type has to be removed from Messages API requests when you move from Claude Sonnet 5.5 to Claude Opus 5.6 (`claude-opus-5-6`).

Then, if you run on Amazon Bedrock, search for `computer_20251124`. That computer use tool must be replaced with the computer use toolset there. The Bedrock replacement also applies to code coming from Claude Opus 5.5, while the `between_tools` removal is listed only for Claude Sonnet 5.5. Since swapping the tool changes `tools`, roll it out in new conversations. Doing it in a running one might mean dropping blocks that fail.